**Q: Where does `eager_input_streaming` go? A header, the top level of the request, somewhere else? Context: Claude Sonnet 5.6 with computer use, Python.**

It goes on the tool definition itself. Set it on each user-defined tool (one of your own) that needs it:

```python
my_tool = {**my_tool, "eager_input_streaming": True}
```

The setting replaces the `fine-grained-tool-streaming-2025-05-14` beta header in Claude Sonnet 5.6 requests that use `computer_toolset_20260801`, the toolset through which this model supports computer use. Delete the header when you add the setting, because a request that combines that header with the toolset fails with a 400 error. The replacement is chosen tool by tool, so tools that don't need it can be left as they are.